A research programmer configured a script to run whenever Claude Code edits her analysis files, but it never starts. The normal debug log doesn't tell her enough about why the script wasn't selected.

Her script is a hook, and Claude Code runs a hook when its event fires and its matcher, a pattern such as `Write|Edit`, matches. To see more of that selection step, she sets the environment variable `CLAUDE_CODE_DEBUG_LOG_LEVEL=verbose`. Claude Code then logs more granular hook matching details, such as hook matcher counts and query matching.

```bash
CLAUDE_CODE_DEBUG_LOG_LEVEL=verbose claude --debug-file hooks.log
```

The extra lines go to the debug log, here `hooks.log`. If she runs `claude --debug` instead, she reads them at `~/.claude/debug/<session-id>.txt`, because that flag doesn't print to the terminal.